# Design note: adopting the Anthropic Terraform provider for organization resources

**Goal.** Manage workspaces, service accounts, and federation through the Anthropic Terraform provider, with clear expectations about state contents, upgrades, and bug reports.

**State contents.** State is Terraform's plain-text record of managed resources. For organization resources it will show our workspace and service account layout, federation issuers and rules, encryption key identifiers, and, for OpenTelemetry destinations, endpoint URLs plus header names. No secrets are included in that data. It does reveal who can act in the organization, both people and service accounts.

**Member data sources.** Two data sources read members: `anthropic_organization_user` and `anthropic_organization_users`. Using either one adds names, emails, and roles of members to state. We add them to a configuration only when it has a use for member data.

**Release policy.** The provider is in beta. It generally follows the conventions of Semantic Versioning 2.0.0, with two caveats. A minor release may include changes that are backward-incompatible, and resource types or their arguments may shift enough that our configuration has to be edited. We therefore commit the lock file and take each new release at a time we pick.

**Reporting failures.** For an API error, the provider's output gives the message, the error type, the endpoint, and the request ID. Whoever hits a problem copies the request ID into an issue opened in the `anthropics/terraform-provider-anthropic` repository on GitHub.